Upload first, reference second: that is the order for getting a local PDF into a Claude API message by way of the Files API. Step one sends the file and yields metadata containing an ID. Step two wraps that ID in a document block for the message. In the Anthropic Java SDK (2.56.0 or later, no beta header) the steps are `client.files().upload(...)` and `DocumentBlockParam.builder().fileSource(...)`.

```java
import com.anthropic.models.files.FileMetadata;
import com.anthropic.models.files.FileUploadParams;
import com.anthropic.models.messages.DocumentBlockParam;
import java.nio.file.Paths;

FileMetadata meta = client.files().upload(
    FileUploadParams.builder().file(Paths.get("/path/to/doc.pdf")).build());
DocumentBlockParam doc = DocumentBlockParam.builder().fileSource(meta.id()).build();
```